**Resumable Messages and its effect on `stop_details`**

Resumable Messages changes when the Claude API fills in `stop_details`. Ordinarily the object is populated only for a refusal (`stop_reason: "refusal"`) and is `null` for every other stop reason. With Resumable Messages turned on, every response carries it, and its `type` repeats `stop_reason`. A response that stopped for a tool call then includes these fields:

```json
{"stop_reason": "tool_use", "stop_details": {"type": "tool_use"}}
```

The presence of `stop_details` is therefore no sign of a refusal in that mode.